Firecrawl's next step with Claude Tag, Anthropic's agent for team channels, was more systematic pull request testing, which the team was building at the time of Anthropic's case study. Cofounder and Chief Growth Officer Eric Ciarla also stated a broader wish: "I would like to extend the workflows that help across the company, from gathering research to preparing launch material and answering questions about our data."